# Design Note: The GitHub App Behind Claude Code on GitHub Enterprise Server

An Owner who connects a GitHub Enterprise Server (GHES) instance to Claude Code (Team and Enterprise plans) through the guided setup creates a GitHub App from a manifest, a pre-filled app configuration. One set of permissions and webhook events covers cloud sessions, Code Review, Claude Security, and plugin marketplaces.

**Read and write access**

| Permission | Purpose |
| :- | :- |
| Contents | Cloning repositories and pushing branches |
| Pull requests | Creating PRs and posting review comments |
| Issues | Responding to issue mentions |
| Checks | Posting Code Review check runs |
| Repository hooks | Creating a webhook on a plugin marketplace repository when **Sync automatically** is on for that marketplace, on the **Marketplaces** tab or page in claude.ai's **Organization settings** |

**Read access**

| Permission | Purpose |
| :- | :- |
| Actions | Reading CI status for auto-fix |
| Commit statuses | Reading CI status from providers that report commit statuses instead of check runs |
| Merge queues | Reading the commits in a merge queue and receiving `merge_group` events |
| Metadata | Required by GitHub for all apps |
| Organization members | Matching the Claude GitHub App on github.com, which uses it to check a connecting user's organization role when linking an installation |

**Webhook events**

An app created by the guided setup subscribes to eleven events:

```text
pull_request
issue_comment
pull_request_review_comment
pull_request_review
pull_request_review_thread
push
check_run
check_suite
status
merge_group
release
```

On an instance that lacks the Merge queues permission or the `merge_group` event, the app is created with the manual setup and both are omitted.